**Q: MCP Maintainer vs. Core Maintainer: who sponsors, who approves?**

The two roles in the Model Context Protocol (MCP) project follow different routes.

A Maintainer is the steward of a named area, such as an SDK, a tool, a docs area or a group. A nominee for Maintainer needs one sponsor, who is either a Maintainer or a Core Maintainer, and the Core Maintainers approve the nomination.

A Core Maintainer provides project-wide technical leadership. One sponsor is not enough for this role: the candidate is nominated by a majority of the Core Maintainers, and the Lead Maintainers, who hold the project's founding role, approve the nomination. Lead Maintainers may instead appoint a Core Maintainer directly.